**MCP tasks in the Claude Code VS Code extension and desktop app**

An MCP task is a long job, such as a build or a report export, that a Model Context Protocol (MCP) server runs itself. MCP tasks can work in the Claude Code VS Code extension and in local sessions of the desktop app. Both places require Claude Code v2.1.331 or later and a session that fetches feature flags. One more requirement applies when the server is a claude.ai connector used in the desktop app: Claude Desktop must be v18.57950.2 or later.